A QA engineer builds a tool that finds buttons in app screenshots with Claude. He shrinks every screenshot with one hard-coded set of limits and now has to support a second model.

Claude models belong to one of two resolution tiers, and each tier has its own image limits. Before shrinking anything, he should look up the tier of the model he is calling and pass the matching values to `resized_size`, Anthropic's Python reference helper, which he copies into his project. Its signature is `resized_size(width, height, max_edge=1568, max_tokens=1568)`. `max_edge` is the longest allowed side in pixels and `max_tokens` is the visual token budget. The defaults describe the standard tier, while high-resolution-tier models need 2576 and 4784.

```python
# Standard tier
resized_size(1920, 1080)

# High-resolution tier
resized_size(1920, 1080, max_edge=2576, max_tokens=4784)
```